**Gateways, proxies and model routers in preserved-thinking captures**

A gateway, proxy or model router sits between application code and the Claude API, and a router can rewrite the system prompt, the tools or the history after the code has built a request. Those three parts are what preserved thinking checks: on models such as Claude Fable 5.1, a `thinking` block's `signature` records the `system` prompt, the `tools` and every earlier message. When such a layer is in the path, capture request bodies for diagnosis as they leave it.